PDF, plain text and custom content are the supported document formats for the Claude API's citations feature, which returns the passages behind Claude's claims. They differ in chunking, meaning the division of content into the smallest citable units. By default, the API chunks PDFs and plain text into sentences automatically. With custom content, it takes the content blocks exactly as you supplied them and performs no further chunking.